An API designer named Rafael is adding a public function to the Anthropic SDK for Java that takes a Java type and produces a description of its JSON shape. He is settling the signature and wonders whether the project expects anything in particular there.

It does. The repository's own rules in REVIEW.md of anthropics/anthropic-sdk-java cover any public function that derives a JSON schema from a `Class`. Such a function needs a `JsonSchemaLocalValidation` parameter, that parameter must be the last one, and it must default to `JsonSchemaLocalValidation.YES`. A reviewer reports as Important each way of missing this: no such parameter at all, one placed anywhere but last, or one that does not default to `JsonSchemaLocalValidation.YES`. Rafael puts the parameter at the end of his list with that default.